`section_markdown` is the only thing that Claude is told to return by `copyedit_section.md`, the copy-editing prompt of the Clinical Trial Forecast skill in Anthropic's anthropics/life-sciences repository. It holds the rewritten part of the report as markdown and begins with the same heading as the input part. The instruction in the prompt reads:

```
Return `section_markdown` only (markdown, starting with the same heading as the input).
```